Turning clinical notes into structured data, with every value traceable to the exact words of the note and gaps left as nulls instead of guesses, is the job of one skill in Anthropic's Claude for Healthcare plugin. That skill is clinical-note-extract, found in the anthropics/healthcare repository on GitHub. Because the whole plugin is experimental, qualified human review is required before its output informs any patient-care or coverage decision; Anthropic states that the plugin has not been validated for clinical use and is not a medical device.